**I sent `settings` along with my request to set up a Slack channel for Claude Tag, and the settings were refused. I assume the whole thing rolled back and the channel isn't set up?**

It didn't roll back. In the Claude API's beta Organization endpoints, `POST /v1/organizations/claude_tag/slack_channels` treats setting the channel up and applying `settings` as two steps. The optional `settings`, when sent, is applied as an update applies it. If that second step is refused, the response is the refusal, but the channel stays set up with every setting unset. The error's `details.slack_channel_id` holds the channel's identifier, so you can tell from the error which channel now exists without its settings.